# Four NDA clauses compared: positions and compromises in triage-nda

The triage-nda skill in Anthropic's Legal plugin (knowledge-work-plugins repository) gives Claude standard positions on common problems in non-disclosure agreements (NDAs). The positions differ in what they ask for first and in how much room they leave.

**Clauses the skill would keep out.** Employee non-solicitation is the clearer case. The skill holds that such provisions do not belong in NDAs and are appropriate in employment agreements, M&A agreements or specific commercial agreements, so its redline deletes them entirely. Should the counterparty insist, the fallback covers only targeted solicitation, not general recruitment, for a short term of 12 months.

Residuals clauses, which concern information that people retain from a disclosure, are to be resisted. A clause that is too broad effectively licenses use of the disclosing party's confidential information for any purpose. Where one is required, the skill sets three limits: it covers general ideas, concepts, know-how or techniques retained in the unaided memory of individuals who had authorized access; it explicitly excludes trade secrets and patentable information; and it grants no IP license.

**Clauses the skill would cut down.** An overbroad definition of confidential information is narrowed. The standard position is non-public information disclosed in connection with the stated purpose, with clear exclusions. The redline confines the definition to information marked or identified as confidential, or that a reasonable person would understand to be confidential given its nature and the circumstances of disclosure.

A perpetual confidentiality obligation is replaced with a defined term: 2-5 years from disclosure or termination, whichever is later. The skill accepts that trade secrets may warrant protection for as long as they remain trade secrets, and its redline offers a trade secret carveout for longer protection of qualifying information.